Someone who wants Claude to answer a question about their data, whether that means fetching one number, running a full analysis or producing a formal report, can ask it in plain language after a slash command. The form is `/analyze <natural language question>`. That command belongs to the Data Analyst plugin (`data`), found in Anthropic's anthropics/knowledge-work-plugins repository on GitHub, and the plugin is installed with:

```
claude plugin marketplace add anthropics/knowledge-work-plugins
claude plugin install data@knowledge-work-plugins
```